Finance analysts ask Claude for quarterly reports through a remote reporting connector, and the calls give up before the slow queries finish. Their administrator wants this one server to get more time without changing the wait for every other connector.

In Claude Desktop on 3P, the remote server's entry in `managedMcpServers`, the list of administrator-managed MCP servers, accepts the integer `toolTimeoutSec`. It is the maximum number of seconds Claude waits for one tool call to that server, and for those calls it takes the place of `mcpToolTimeoutSec`. When the field is empty, the MCP tool call timeout applies.

```json
"toolTimeoutSec": 900
```

The value must be a whole number from 5 to 3600. Any other value is ignored, so `7200` would not buy two hours. Progress messages from the server do not extend the limit.